An enterprise architect at a furniture manufacturer has inherited dozens of direct links between systems, along with some scheduled file exchanges. Each has its own login method and its own logs, and nobody tracks which version a partner uses. He needs a target design to propose at the next planning meeting.

The answer in Anthropic's Code Modernization Playbook is consolidation. According to the playbook, modern integration architectures bring legacy point-to-point and file-transfer integrations together into managed API gateways. Such a gateway provides three things centrally: security, monitoring and version management. The playbook's reason for moving is that point-to-point integrations grow into complex webs of dependencies and file transfer protocols struggle with real-time requirements. In his proposal, the architect can match the scattered logins to centralized security, the separate logs to centralized monitoring, and the untracked versions to version management.